**Q: I marked a plugin's MCP tool as Blocked in Organization plugin settings, but Claude Code still uses it. The same server is also in Managed MCP servers. Which one wins?**

**Managed MCP servers** wins. Normally, **Organization plugin settings** on the Enterprise Admin Console's **Plugins** page (**Organization settings > Desktop 3P**) applies to a plugin's MCP server with the matching **Server name**: Claude can't use a tool set to **Blocked**, and Claude Code asks before using a tool set to **Ask each time**.

When **Managed MCP servers** on the **Connectors** page has an entry with the same name, Claude Code in the terminal uses only that entry's **Tool policy**. This holds even if the entry has no policy. Set **Blocked** and **Ask each time** in the managed entry's **Tool policy**.